**Q: I set someone to Unassigned on the Users page in Claude for Government, and later they had a seat tier again. I assumed my manual setting was final. What happened?**

A manual setting is not final for users that your directory provisions. In Claude for Government, directory provisioning can overwrite a role or seat tier that an owner sets on the **Users** page, and that includes **Unassigned**, the state in which a person has no model access. If this person's account comes from your directory, provisioning may be what changed it.

Check their directory groups too. When one of a user's groups is mapped to a seat tier, the mapping puts them back on that tier, so change the mapping or the user's groups before editing the tier by hand.